**`v1a,` signatures in the MCP Events extension**

`v1a,` is the Standard Webhooks prefix for an asymmetric ed25519 signature. In the MCP Events extension (SEP-3415, created 2026-10-05), a server MAY add one to webhook deliveries and verification POSTs, appended alongside the `v1,` HMAC signature and not replacing it. With it, a receiving gateway can verify which server sent a delivery, enforce an allowlist of known servers, and stay protected if an HMAC secret leaks. The feature is optional on both sides, and endpoints that do not enforce server identity ignore `v1a,`.